# Reference card: non-user actors in the Compliance API Activity Feed

In the Compliance API Activity Feed, `actor` is a discriminated union: the value of `actor.type` decides which other fields accompany it. Seven types are documented. One is `user_actor`, for signed-in claude.ai or Claude Console users and for processes Anthropic runs on their behalf. The remaining six fall into three pairs.

**Keys issued to the customer**

- `api_actor`: a request reached the Claude API or the Compliance API with a customer-issued API key. Fields are `api_key_id`, `ip_address`, and `user_agent`. A Compliance API call yields this type whether it was made with a Compliance Access Key or an Admin API key.
- `admin_api_key_actor`: an organization admin managed users, invites, workspaces, or API keys through an Admin API key. Fields are `admin_api_key_id`, `ip_address`, and `user_agent`.

**Identity and sign-in**

- `unauthenticated_user_actor`: the action took place before sign-in finished, as with `sso_login_initiated`. Fields are `unauthenticated_email_address`, `ip_address`, and `user_agent`.
- `scim_directory_sync_actor`: an identity provider such as Okta, Microsoft Entra ID, or JumpCloud pushed a change over SCIM directory sync. Fields are `workos_event_id`, `directory_id`, and `idp_connection_type`, which is nullable and takes values like `OktaSCIMV2` or `AzureSCIMV2`.

**Anthropic**

- `anthropic_actor`: Anthropic acted on the organization, for instance with internal tooling. Its `email_address` is always `null`. The field exists to match the shape of `user_actor`, and Anthropic operators are not represented by individual email.
- `system_actor`: Anthropic systems ran automated background processing with neither a user credential nor a customer credential. Its `service` field names the automated process when that is known and is `null` otherwise.